An audit script that lists Claude Managed Agents (beta) vaults with default settings undercounts them. Vaults are per-user collections of credentials, and once a vault or a credential is archived, list results skip it, even though its record is still retained. To cover the archived records as well, the script must add one parameter to its list requests for vaults and for credentials: `include_archived=true`.